**OEE in the `daily-production-report` skill**

Step 3 of the `daily-production-report` skill, in the Claude for Manufacturing plugin, computes OEE (overall equipment effectiveness) per asset or per line. The three components of OEE, which are availability, performance and quality, are always shown separately. A component that is missing is never substituted with 1.0. Before computing, Claude is told to read the skill's `reference/oee.md` file, because, in the skill's words, "the denominators carry real traps."